**Decision guide: which date applies to which metric?**

Comparing a company with its peers raises a dating question for each metric. The `earnings-preview-single` skill, part of the S&P Global plugin in anthropics/financial-services, gives Claude a separate rule for each case when it builds an earnings preview.

**If data is still being collected in Phase 3 (Competitor Analysis),** no price-to-earnings (P/E) ratio or return is computed yet. The raw figures go to disk under `/tmp/earnings-preview/`, and the calculations are made from those files in Phase 6 (Verification).

**If the metric is a comparative stock return** (YTD, 1-year, 30-day or 90-day), the dates are shared. The Date Consistency Rule requires exactly the same start and end dates for all tickers. Once `prices.csv` is fully written, the first trading date present in every ticker's data becomes the common base date. Starting the subject on Feb 19 and its peers on Feb 28 is not allowed. When one ticker's history begins later than the rest, all calculations use the first overlapping date. The appendix states the base date for every return calculation.

**If the metric is an LTM (Last Twelve Months) P/E,** the periods are specific to each company. The P/E Currency Rule uses a company's latest four reported quarters in `peer-eps.csv` and rejects a fixed calendar window applied to all. A peer with Q4 2025 results counts that quarter even when the subject company has reported only through Q3 2025. The appendix notes the four quarters used each time.

**If the metric is market cap,** the Market Cap Date-Stamp rule applies. The date to report is the `retrieval_date` in `peer-market-caps.csv`, and a mismatch with the report date is noted in the appendix.